# Troubleshooting: Archiving Dreams in the Claude API

These entries cover `POST /v1/dreams/{dream_id}/archive` in the Dreams API, which is in research preview. A dream is an asynchronous job that reads a memory store and past sessions and writes a reorganized version of the store.

**The archive call returns a 400 error.**
Look at the dream's status. A `pending` or `running` dream cannot be archived, and the attempt produces a 400. Cancel the dream, then archive it. The statuses that the endpoint accepts are `completed`, `failed` and `canceled`.

**It is unclear which value belongs in the URL.**
The only path parameter is `dream_id`, a string that identifies the dream to archive. Dream IDs look like `drm_...`. The value is the ID of the dream itself, not the ID of a memory store that the dream read or wrote.

**A dream has vanished from the list.**
It may have been archived, since archiving removes a dream from the default list of dreams. The dream remains available: fetch it by its ID.

**A dream was archived by mistake.**
There is no way to reverse the operation, so the dream stays out of the default list. Fetching it by ID continues to work.

**The same dream was archived twice.**
Nothing needs fixing. When the target is already archived, the endpoint returns the dream unchanged. If a connection dropped during the first call and its outcome is unknown, sending the request again does not alter a dream that the first call already archived.